Agent latency on the Claude API refers to the whole task, not to a single response. An agent works in a loop of repeated model calls, and the wait that matters includes every one of those calls plus everything that occurs between them, such as tool execution. The time to finish of one response, meaning the wait until that response is complete, is only one piece of the total.